Replaying a Claude Opus 5.6 transcript from an account unrelated to the original still gets a response, but the API drops its thinking blocks and charges nothing for them. The same holds for reasoning written by Claude Fable 5.2, Claude Mythos 5.2, Claude Sonnet 5.6, Claude Sonnet 5.5 and Claude Haiku 5.5: it is usable only in the producing account or a linked account, with the meaning of "account" varying by platform. This account tie is part of preserved thinking.